Before each request, a Go freight-quoting agent runs a hand-written filter over its history to clear out thinking and tool calls left by a model that refused mid-turn. The maintainer would like to delete it.

With client-side fallback (beta), the Go SDK's `betafallback.BetaRefusalFallbackMiddleware()` does that cleanup, and so do C#'s `BetaRefusalFallbackHandler` and Java's `BetaRefusalFallbackInterceptor`. A `fallback` block marks the point where another model took over. In any history turn that contains one, these three SDKs remove the `fallback` blocks plus the following content that sits ahead of the last one:

- thinking blocks
- `connector_text`
- all `tool_use` blocks
- any `server_tool_use` that has no result

The Go filter can go. It would still be needed in Python, TypeScript or Ruby, which strip none of these, and in PHP, which strips only unanswered `tool_use` blocks on streaming requests.